**I figured workspaces were optional when creating a federation rule on Claude Platform. Can I leave them out entirely?**

They aren't optional. A create request for a Workload Identity Federation (WIF) rule, the resource that binds an issuer to a service account, must carry one of two things. Send a `workspace_id`, and the rule is enabled in that workspace as soon as it is created. Or send `applies_to_all_workspaces: true` instead.

Starting with a single `workspace_id` doesn't lock you in, since the Admin API lets you add more afterward through the `/federation_rules/{rule_id}/workspaces` subresource. Remember that the service account also needs to be a member of a workspace before federated tokens can act there; membership in the organization's default workspace is implicit.